**I added `~/.local/bin` to my PATH for Claude Code, and the terminal inside my editor still says `claude` isn't found. What did I miss?**

On macOS and Linux, check three causes.

The terminal may predate the change. A window that was already open keeps its old PATH, and a terminal inside an editor takes its PATH from the editor. Quit and reopen the editor, or open a new window.

The line may not have been saved. Check, substituting your shell's file name:

```bash
grep -n '.local/bin' ~/.zshrc
```

It prints the line and its line number if present. If nothing appears, save and apply the PATH line again.

The line may be in another shell's file. Run `echo $0` to see your shell, then add and apply the line in that shell's configuration file.